A member's one-to-one chat with Claude, a member's account, a project, an environment, the organization, and an Enterprise Grid as a whole all appear in one Claude Tag API message as examples of Bundle attachments that the API doesn't support editing. That message directs the edit to claude.ai. A second message reads "bundle_id: the bundle has an attachment this API doesn't support editing; its {plugins or credentials} are edited in claude.ai". Deleting credentials remains possible through the API, a beta for Claude Enterprise organizations only. Both messages accompany the `400` code `bundle_attachment_not_supported`.